`cowork_metrics`, an object in the Claude API's List User Activity response (`GET /v1/organizations/analytics/users`), includes `message_count` for messages sent in Cowork sessions, `skills_used_count` for total skill invocations, `distinct_skills_used_count` for distinct skills used and `distinct_session_count` for distinct Cowork sessions. The two distinct counts are approximate in date-range mode (a request spanning `starting_date` to `ending_date`), with typical error under 2%, and null on aggregated rows where a distinct count cannot be computed. Access requires a Claude Enterprise plan and an API key with the `read:analytics` scope.